A data analyst who builds dashboards for a living wonders which of the entries that claude.ai leaves in her browser measure usage. Names such as `ln_or` and `li_giant` give her no clue.

Both are among Anthropic's Analytics cookies, which enhance the performance of its Services but are not necessary to deliver them. The first-party ones, set by Anthropic, are `ajs_anonymous_id` and `ajs_user_id`, lasting 1 year. Google supplies various Google Analytics cookies with various domains and lifespans. LinkedIn sets four on .anthropic.com and claude.ai: `li_giant` (7 days) and `oribi_cookie_test` (session) for conversion tracking analytics, plus `oribili_user_guid` (1 year) and `ln_or` (1 day) for analytics.

To control how and when her personal data is shared or used, she clicks "Settings > Help > Your privacy choices" in the overflow menu of claude.ai.